**Q: Got a skill URI from another skill. It's not in `skills/list`. How do I get its metadata and digests?**

Call `skills/get`. In SEP-2640, the MCP Skills Extension proposal created on 2026-04-23, `skills/get` is the retrieval mechanism: it returns the entry for a single skill by URI. The entry holds the skill's metadata and the digests of its files.

How the host arrived at the URI makes no difference. It could have come from a listing, the server's instructions, another skill, or the user, and the method also works for skills that no listing mentions. Every server declaring the extension implements `skills/get`, answering for a skill it serves and returning an error otherwise. SEP-2640 is Final and records the design as accepted, without later protocol changes.